**Q: Why can't I update my best-cost figure the moment a cheaper Claude model/effort cell scrapes past the eval floor?**

One run that close may be luck. In the model × effort cost walk, the incumbent's cost c* decides which cells get pruned. A cell whose margin over the quality floor lies inside the noise bar (the eval's run-to-run variation) therefore needs a second run, n >= 2, before it is promoted and c* moves. A false pass is the expensive error: it sets c* and prunes the true winner, and the final confirmation run exposes the mistake only after those pruned cells are gone. Swings of this kind have been measured. One winner passed at 11 of 20 on a single repeat, then scored 6 of 20 on the identical configuration.